**Q: We want to see whether people spend tokens in chat, Claude Code or elsewhere. What labels will the Claude Enterprise per-user report use?**

Add `group_by[]=product` to the legacy `GET /v1/organizations/analytics/user_usage_report` request, because `product` stays null otherwise. Values include `chat`, `claude_code`, `cowork`, `office_agent`, `claude_in_chrome`, `claude_design`, `claude-tag`, `chat_cowork_unified`, `claude_meetings`, `science` and `cc_security_autopatch`. The hyphenated `claude-tag` is Claude Tag, the Claude product in Slack, and `cc_security_autopatch` is work that Claude Security runs for the organization.

Even when grouped, `product` can be null if usage cannot be attributed to a known surface, and some unattributed usage is reported as "other". The report includes only usage attributed to a user account; for all usage by product, call `GET /v1/organizations/analytics/usage_report` with `group_by[]=product`. Your key needs the `read:analytics` scope.